Thinking stays free of the structured outputs schema on Claude Mythos Preview and on models with a version number of 5.5 or lower. For these models the Claude API compiles the JSON schema into a grammar, and the state of that grammar resets between sections. The reset is the reason the schema places no constraint on the thinking, even when the request uses both features.